**Q: The Claude Code Analytics API names a community plugin, yet our OpenTelemetry loaded events call the same plugin `third-party`. Shouldn't they agree?**

They follow different rules, so both are correct. In the Claude Code Analytics API, plugins from the official and community marketplace tiers are reported by name, and every other plugin is reported as `third-party`.

The OpenTelemetry plugin loaded event draws the line more tightly. It names official-tier plugins only, and for both the community and third-party tiers it puts the literal string `third-party` in `plugin.name` and `marketplace.name`, unless `OTEL_LOG_TOOL_DETAILS=1` is set. The community tier is where the two differ by default: named in the Analytics API, masked in the loaded event.